A crypto desk intern is asked to document how the team pulls two things through Claude: the activity of top-ranked bettors and an hourly price outlook. Her supervisor wants tool names, not descriptions.

Both come from the Polywhaler plugin for Claude, and each area has three tools. Smart Money is Polywhaler's name for its data on wallets ranked by Smart Money Score, what they are buying, and net whale flow by category. Its tools are get_smart_money_flow, list_smart_money_leaderboard and list_smart_money_trades.

The price outlook is Polywhaler's hourly Bitcoin forecast, which is fitted to Polymarket and Kalshi price markets and comes with its source markets and history. Its tools are get_btc_forecast, list_btc_forecast_markets and list_btc_forecast_history.

All six are read only. Her notes should also record Polywhaler's caveat that Smart Money scores are algorithmic estimates from public trading activity, not findings about any person and not financial advice.